"Who links to us now, and are those sites any good?" The director of a regional food bank put that question to her volunteer webmaster after a redesign of the charity's website. He has an Ahrefs account and a long list of linking pages that he does not know how to judge.

For this job, the Ahrefs Skills - Automations.app plugin in the Claude marketplace includes `ahrefs-backlink-audit`. Backlinks are links from other sites to one's own, and referring domains are the sites those links come from. The skill audits Ahrefs backlinks and referring domains on three points: relevance, recent changes, and source quality. Relevance and source quality speak to whether the linking sites are any good, and recent changes speak to what has shifted lately.

Like all twelve skills in the plugin, it is read-only. The webmaster adds the plugin through "Add to Claude" on its listing.